**When auto mode blocks ordinary internal work**

Claude Code's auto mode uses a classifier that blocks actions it judges to be aimed outside your environment, so everyday operations on company infrastructure can be stopped when the classifier hasn't been told that infrastructure is yours. The fix is to declare the repositories, storage buckets, and domains your organization trusts. Declarations like these, along with other cross-project rules such as organization-wide deny rules, go in the `autoMode` settings block.